**Q: I'm building a support bot, and on the first turn it really needs to run my order lookup tool. The Claude model I'm on refuses `tool_choice: {"type": "tool", "name": "..."}`. How do I point it at that tool now?**

Use `auto` and make the request in words. On Claude models that don't support forced tool use, set `tool_choice` to `auto` (the default) and ask for the tool in a `user` message:

```json
{"role": "user", "content": "Use the lookup_order tool to check order 4812 before you reply."}
```

Then check that Claude actually called the tool. The message steers the model toward the tool rather than forcing the call, so your code should verify the result. Switching to `{"type": "any"}` doesn't help, because these models reject it with the same 400 `invalid_request_error`.